Dmitri administers infrastructure for a logistics company. A developer asks him to install a warehouse tool program on every machine that runs the company's Claude assistant, because every example she has seen keeps the two together. Dmitri would prefer to run that program in one place and reach it across the network.

MCP allows his layout. The MCP client is the bridge inside the application's server, and the MCP server is the program that provides the tools. Running both on one machine over standard input/output is the most common setup, but it is not the only one. MCP clients and servers can also connect over HTTP, WebSockets and various other network protocols. Dmitri can host the MCP server separately and have the MCP client talk both ways with it over one of those, for example WebSockets.